**Status lines at the front of the system prompt**

A status line at the front of the system prompt broke the prompt cache each time it was renewed in Anthropic's October 20, 2026 Messages API test. A new line there wrote the whole prompt, about 101,000 tokens, again. Three other changes did not repeat their writes: the request after a mid-conversation system message, after a top-level effort change, or after 25 tokens appended to the system prompt read the new prefix, meaning the freshly cached prompt. Models tested with the 5-minute cache were Claude Fable 5.1, Claude Opus 5.5, Claude Sonnet 5.5, and Claude Haiku 5.5.